"Claude for Security Leaders, Level 2," a workshop from Anthropic, is aimed at security individual contributors and leaders, from engineers, analysts and architects to managers, directors and VPs. The fields Anthropic lists are application and product security, security engineering, security operations, cloud and infrastructure security, and DevSecOps. Engineering leaders who own the security of their code are a second intended audience.